**Q: I'm nervous about touching our live Linked billing app. If I upload a new logo and change my mind, is it already replaced?**

Not until you confirm. For a live Linked billing app in the Claude Platform OAuth beta, you upload or remove the logo on the **Appearance** tab in the Claude Console, and a dialog box then opens. Clicking **Send to review** makes the change. Canceling leaves the existing logo untouched.

That safety step applies to a live app with no change under review. When the status is **Testing**, **In review**, or **Not approved**, a logo upload or removal saves with no confirmation dialog.